**`ResourceTemplate` in the MCP TypeScript SDK**

`ResourceTemplate` is imported from `@modelcontextprotocol/sdk/server/mcp.js` and passed to `server.registerResource` in place of a fixed URI, so that one Model Context Protocol (MCP) resource registration serves many URIs. The handler receives the template variables as its second argument. The `build-mcp-server` skill's reference shows:

```typescript
import { ResourceTemplate } from "@modelcontextprotocol/sdk/server/mcp.js";

server.registerResource(
  "file",
  new ResourceTemplate("file:///{path}", { list: undefined }),
  { name: "File", description: "Read a file from the workspace" },
  async (uri, { path }) => ({
    contents: [{ uri: uri.href, text: await fs.readFile(path, "utf8") }],
  }),
);
```

With fastmcp in Python, the template goes straight into the decorator, `@mcp.resource("file:///{path}")`, and the variable becomes the function parameter `path: str`.